iVerify, Strider and Synack are Cybersecurity entries in Anthropic's "Powered by Claude" directory of businesses that use Claude. iVerify offers mobile EDR (endpoint detection and response) for iOS and Android against fileless malware, smishing, malicious apps, ransomware and credential theft. Strider runs an AI-driven Strategic Intelligence Platform for nation-state risks and competitive threats. Synack's Sara, short for Synack Autonomous Red Agent, adds autonomous AI with human-in-the-loop analysis to its Penetration Testing as a Service (PTaaS) platform.